Terminal, IDE extension or Claude Desktop makes no difference to how on-machine Claude Code work is labeled. What matters is whether it is captured: the organization must have the Compliance API enabled, and the user must be signed in with a Claude Enterprise account. Running through a third-party cloud platform such as Microsoft Foundry, Amazon Bedrock, or Claude Models on Google Cloud (Google managed), or authenticating with a Claude Console Developer API key, keeps a session out. Returned sessions come from the local session endpoints with `product_surface` set to `claude_code`.